Once an eval variant has been compared, it receives no further reps of a task. Extra repetitions go into fresh variants, one for the last kept version of the system and one for the new version, with names that pair up: `baseline-rerun-v1` and `v1-rerun`. The exception is a task whose only result is a harness error, which is filled in inside its own variant. Claude follows these rules when rerunning an unclear result under the `single-agent-loop` skill, part of Anthropic's single-agent-loop-kit repository for moving a multi-agent system toward one agent loop.